An administrator of a Claude Enterprise organization who needs members to get an earlier version of an organization-owned Plugin can switch the served version without uploading anything again. The switch adds no version to the Plugin, but it has a lasting side effect: the served version becomes pinned, and at present there is no way to remove the pin in claude.ai or through the API. The Plugins API operation that does this is Update Plugin, called as `POST /v1/organizations/plugins/{plugin_id}`.